Running `./cma-server check-gateway` checks how an MCP gateway treats agent identity tokens, the short-lived JWTs that a self-hosted Claude Managed Agents server signs to name an agent. The command sends the gateway a mix of valid and invalid tokens. Each request it sends produces one printed line containing the gateway's answer. After those lines, a passing run prints a line beginning with `check-gateway: PASS` and exits with code `0`. A failing run exits with code `1` and describes the problem on a line beginning with `check-gateway:`.